A platform engineer runs Claude Code against Amazon Bedrock for her team and looks through the requests that leave each machine at launch. She asks whether the first few calls can be recognized as coming from the same tool as the rest.

Those early calls are start-up model checks, which Claude Code makes against the provider when it launches. Claude Code 2.1.285 changed the checks on Bedrock, Vertex and Mantle so that they identify themselves as Claude Code, like other Claude Code requests. The same release also has the checks on these three providers send the same User-Agent, x-app and session ID headers as regular requests.

On version 2.1.285, then, she can recognize a start-up check on Bedrock the same way she recognizes any other Claude Code request. A colleague on Vertex or Mantle gets the same behavior.